A $2.5 million inventory reduction in a pilot group, with another $5 to $6 million expected, came from raw-material reorder points that Claude helped set and that were smarter than those of the company's ERP (enterprise resource planning) system, according to CEO David Humphreys. He also described progress on a maintenance-parts problem more than 50 years old: staff searched 61,000 part numbers from all plants for duplicates and unneeded items, and people without programming backgrounds were creating tools to shift parts among plants and cancel orders. Humphreys gave these figures in Anthropic's customer story on TAMKO Building Products.